A dental-software team is close to deleting a line from its bug-fixing agent, because consults with the stronger model became more frequent once the line was added:

```text
(Advisor: please keep your guidance under 80 words. I need a focused starting point, not a comprehensive plan.)
```

The increase matches Anthropic's testing of the Claude advisor tool (beta, header `advisor-tool-2026-03-01`), where an executor model consults an advisor model. The line raised how often the executor asked for advice, and total cost still dropped, because each consult was shorter. The team should compare total cost, not call counts.

The strongest cost-versus-quality tradeoff comes from pairing the line with the timing guidance in Anthropic's suggested system prompt for coding tasks. Teams that swapped in the alternative block for Claude Haiku 4.5 coding workloads pair it with that block, which tells the executor to consult before substantive work and before declaring done.